When an Owner of a Claude Team or Enterprise organization wants every member to have a plugin from the start, the deciding question is whether members may opt out. If they should be able to switch the plugin off, the availability value to choose in **Organization settings** is **Installed by default**. If the plugin has to stay on all the time, with turning off and removal both blocked for members, the value is **Required**.